When Claude Code cloud sessions run on an organization's own machines, that organization can adjust how they run. It can set permissions, add MCP servers, use lifecycle hooks, supply credentials per session with wrapper scripts, and use on-demand runners, a runner being the program that executes sessions on a host in the network. These five options are the ways to customize sessions in a self-hosted environment. Team and Enterprise plans have the feature as a public beta, and it has to be enabled because the default is off.